**`the session was stopped and nobody has sent input since`**

This string is a refusal reason in the Claude Code mods API. When it appears in a call's result or error, the user has stopped a running turn, such as with Esc or **Stop**. From that interruption until the user's next input, such as a message at the prompt, a mod's calls that start new work in the session are refused. Apart from `$.prompt.submit` and `$.command.run`, this handling of calls and background work after an interruption requires Claude Code v2.1.304 or later.